A specialized job such as building a spreadsheet or a slide deck calls for guidance on how to do it, working code and supporting material. Bundling those three things (instructions, executable code and resources) into one organized unit gives Claude expertise it can find and load on demand for that particular job. Anthropic's name for these dynamically loaded "expertise packages" is Claude Skills.